Waiting for end-of-file does not work when reading from a bash process that stays alive, so an application implementing the Claude API bash tool needs another way to know that a command has finished. In Python, it can write `f"{command}\necho {sentinel}\n"` to the shell's stdin, flush, and collect stdout lines until one of them contains the echoed value. That value is called the sentinel, and it differs on every call, for example `f"__CLAUDE_BASH_DONE_{uuid.uuid4().hex}__"`.